# Timeline of Syracuse University's Claude deployment

This sequence follows Anthropic's case study of Syracuse University. Only some events carry dates, so the undated ones are marked by their relative timing.

**Before the rollout.** Syracuse spent more than a year evaluating multiple AI providers and chose Claude.

**October 2025.** Every student, faculty member and staff member received a Claude license.

**October through April.** Each category of user grew steadily. Peak daily active users increased 394% among students, 214% among staff and 146% among faculty.

**One week after Claude Code arrived (undated).** Anthropic's coding tool drew developers and non-developers right away. Andrew Joncas, Assistant Vice President of Enterprise Data and AI, saw a conference room monitor that read "Claude Code session on writing Extron control system software." One classroom development specialist, with no experience in Python, prototyped control system software with it.

**At the time of the case study.** Most Claude conversations at the university included file uploads. Ryan Elstad, Senior Director and Architect for the Data and AI team, noted how quickly people had adopted Claude connectors, the links between Claude and tools such as Microsoft 365, Confluence and Jira. Clementine, a natural language class search tool built on Claude Opus 4.6, had launched that semester.

**Planned.** Five more phases lay ahead for the class search and registration project. Departments across the university were spelling out their data rules for the first time, and the case study reported that each major project was making the next one faster.